**Operators of Amazon Bedrock, Claude Platform on AWS and Claude Models on Google Cloud**

Amazon Bedrock, one way to use Claude on a cloud account, is operated by AWS and sits inside the AWS security boundary. Claude Platform on AWS has AWS in its name, yet its operator is Anthropic. Claude Models on Google Cloud has two possible operators, Anthropic or Google. The three offerings therefore give three different answers to the question of who runs the service.